A freight-quote agent picks up its unfinished `claude-opus-5-6` turns with a saved token. When one of those follow-up calls fails, the current code gives up, whatever the error was.

Resumable Messages (beta, header `resumption-2026-10-08`) calls that follow-up a resuming request, and the right reaction depends on the failure:

| Failure | Action |
| --- | --- |
| 429 error, 5xx error, stream `error` event, or no response at all | Send it again with the same token |
| 400 error with a `resumption_` code | Apply the fix for that particular code |
| `thread_` code on a message thread | Follow the thread error steps |

Resending has a cost. The API bills each retry that it serves, and a retry can run server tools again. The agent's retry logic should account for both effects.